**Q: I'm new to Claude Code. In a normal terminal session, how do I tell ultrareview to put its findings on the pull request?**

Start the review with the PR number, then select **Run and post the findings to the PR as me** in the launch dialog, the confirmation that appears before the review begins. Ultrareview is Claude Code's research preview code review that runs in the cloud, and posting needs v2.1.227 or later and a pull request on `github.com`.

You can also add `--post` to the command:

```text
/code-review ultra 1234 --post
```

In an interactive session, the flag only preselects the posting choice. Claude Code still shows the dialog and asks you before it launches the review.